**Versioned agents, per-agent tools, and live steering**

Agents in Claude Managed Agents (beta) are reusable, versioned configurations, and each can have specific tools enabled. This Python SDK example enables the prebuilt toolset, turns off two tools, and prints the version:

```python
agent = client.beta.agents.create(
    name="Coding Assistant",
    model="claude-opus-5-6",
    system="You are a helpful coding assistant. Write clean, well-documented code.",
    tools=[
        {
            "type": "agent_toolset_20260401",
            "configs": [
                {"name": "web_search", "enabled": False},
                {"name": "web_fetch", "enabled": False},
            ],
        },
    ],
)
print(f"Agent ID: {agent.id}, version: {agent.version}")
```

Once a session is running, the session event stream lets the application handle events and steer the agent.